Final deliverables, the files an agent produces as its results, are not uploaded by a self-hosted Claude Managed Agents worker (beta). They stay at whatever location the agent wrote them to, which is typically under the working directory. Self-hosted sandboxes have no `/mnt/session/outputs` directory. The instruction to copy deliverables there is part of the session's system prompt on Anthropic's cloud sandboxes, and the system prompt for self-hosted environments omits it.